Tucked in a trivia-night question generator is an old function that builds a single prompt string from speaker markers and asks Claude to continue it. The newer parts of the app look nothing like it, and the maintainer wonders whether it survives an upgrade of the `anthropic` Python SDK from 0.x to 1.x.

It does not. That style is the Text Completions API, which 1.x removed. Four names in a Python codebase give it away:

```bash
rg -n -F "completions.create" src/
rg -n -F "HUMAN_PROMPT" src/
rg -n -F "AI_PROMPT" src/
rg -n -F "max_tokens_to_sample" src/
```

Any match that belongs to Anthropic SDK code has to be edited as part of the upgrade, whether it sits in application code, a test, a README snippet or a notebook in scope. A matching name that is unrelated to the Anthropic SDK is left alone.